# Design note: two tooling choices for a Claude Fable 5.1 coding agent

This note covers a coding agent in which Claude Fable 5.1 leads a task, delegates parts of it to subagents, and sometimes reads dense charts supplied with the task. Both decisions below concern the tools that the harness, the application code around the model, makes available.

## Decision 1: delegation does not block the lead

The lead agent keeps working while its subagents run. The reason is speed: for coding tasks on Claude Fable 5.1, average completion time falls under this arrangement, with quality, token usage, and cost staying about the same. The harness needs three things to support it:

* a tool for starting subagents that responds immediately,
* a path that hands each finished result to the lead in a later `user` message, and
* an additional tool that the lead calls when it wants to wait for a result.

## Decision 2: the model can crop and zoom

Complex images, dense charts among them, are handled best by Claude Fable 5.1 when it can go back and forth between analyzing the picture, cropping it, and checking visually what it found. When answers about such images lose detail, crop and zoom tools are the fix, so this agent includes one from the start.

The crop tool takes a region that the model selects and returns it cropped and enlarged. With that view, the model can inspect particular details more deeply. The tool also scales test-time compute, meaning computation spent while producing an answer, with image tokens.